Fifty employees of one client company need just one user profile between them on the Claude API, because a profile (the record that attributes requests to an end customer) is per company, not per person. Register the company once and keep the result on your customer record, since the registration call isn't idempotent. The value to keep is the `uprof_` ID returned by `POST /v1/user_profiles`, available in the Python SDK as `profile.id`:

```python
profile = client.user_profiles.create(name="Example Corp")
customer_profile_id = profile.id  # store this with the customer
```